cr-create is the skill in the GitBook plugin for Claude that drives an end-to-end GitBook docs review flow from the agent. It works through the GitBook MCP server. Its steps include creating a change request, pushing content and requesting reviewers. The content push covers two cases: updating an existing page and creating a new page.